**Q: We pull Claude Enterprise reporting data into our own scripts. I've been told we need to issue fresh access keys before enabling Chat and Cowork unified. True?**

That's mistaken. If you already use the Cost and Usage API or the Analytics API, your existing access keys work for the new unified Claude experience, which admin settings list as Chat and Cowork unified. The part to review is your validation logic. A script that checks responses against a fixed list of fields or products needs the new ones added. These include the product value `chat_cowork_unified` in the Cost and Usage API and, in the Analytics API, the `chat_cowork_unified_metrics` object and active user counts such as `chat_cowork_unified_daily_active_user_count`.